**Q: I'm sorting topics into the domain files that the data-context-extractor skill suggests, and I keep going back and forth on retention. Does it sit with product usage or somewhere else? And what about subscriptions?**

Retention belongs in `growth.md`, and subscriptions belong in `revenue.md`. The data-context-extractor skill in Anthropic's Data Analyst plugin suggests these scopes for four of its domain files. `revenue.md` covers billing, subscriptions, ARR and transactions. `users.md` covers accounts, authentication and user attributes. `product.md` covers feature usage, events and sessions. `growth.md` covers DAU/WAU/MAU, retention and activation. Under that split, sessions and events go with product, while active-user counts and activation go with growth.